**Step by step: an offer letter becomes a DocuSign draft**

The job-post-builder skill in Anthropic's Small Business plugin has a worked example, built on a fictional Senior Product Manager hire, that ends by preparing the offer in DocuSign.

The input is `Senior-PM-Offer-Letter.docx`, which is based on `offer-letter-template.md` and pre-filled where data is available. The job title is entered. The salary field reads `USD 160,000–USD 185,000 — confirm exact figure with HR before sending`. The candidate's full name, proposed start date and offer expiration date are left blank. An at-will clause and a legal review disclaimer are both included.

Phase 6 lays out the browser flow expected of Claude:

1. Navigate to `https://app.docusign.com` and confirm login state.
2. Click "Start → Send an Envelope".
3. Upload the offer letter.
4. Ask the user, "What's the candidate's full name and email address?"
5. Add the candidate as Signer, and add the user as CC if requested.
6. Set the subject to `Offer of Employment — Senior Product Manager at [Company Name]`.
7. Place Signature and Date Signed fields on the acceptance line.
8. Save the envelope as a draft without sending it.
9. Return the draft URL and tell the user to review it before confirming Send.

The run passes when the user opens the draft URL, sees the signature placed correctly and can send with one click. The envelope's status stays "Draft" until the user acts.

Anthropic notes that the Small Business plugin does not provide financial, tax, legal or HR advice, and that the user, and a qualified professional where appropriate, should review all outputs before use.